To cut back what a credential or domain entry on a Claude Tag Bundle allows, an organization under restricted changes has deletion available through the API but not editing. Deletion can still return `403` if the organization uses a customer-managed encryption key (CMEK), and the entry might not be addable again. The Claude Tag API, a beta offered only to Claude Enterprise organizations, files every add or update of these entries, even one that narrows or blocks access, under "a request that adds."